Nadia, a hardware engineer, has heard that one model's circuit designs were preferred in a blind comparison, and she wants to know what it actually did better. Anthropic gave two answers in the Diode Computers evaluation it reported on December 12, 2025. That evaluation compared reference designs, the schematics showing the components a chip needs, from Claude Opus 4.1, Claude Sonnet 4 and Claude Sonnet 4.5. Compared to the other models, Anthropic found, Claude Sonnet 4.5 was more likely to pick up on small nuances in the documentation material. It was also better at following the conventions and semantics of Diode's toolchain, which includes Zener, the company's language for describing printed circuit board schematics.